**The `"localSettings"` source of `updateSettings()`**

`"localSettings"` is one of two sources accepted by `updateSettings()`, the `Query` method in the TypeScript Agent SDK that writes a setting to disk. This source takes one key, `outputStyle`, with a string value. The value is merged into `.claude/settings.local.json`, the project's local settings file. The running session starts using the new output style on its next request, and later sessions that load the local settings get it too. The call rejects if the session's `settingSources` exclude `"localSettings"`.